After patching a video program and sharing his build, a programmer hears from a friend that he should label it as altered. He asks why that matters. The preamble of the GNU General Public License version 3, reproduced for FFmpeg 7.0.2 in the third-party notices of the GitHub repository anthropics/skills, gives the reason.

It first describes how developers using the GPL protect users' rights, in two steps: "(1) assert copyright on the software, and (2) offer you this License giving you legal permission to copy, distribute and/or modify it." For the protection of developers and authors, it explains that there is no warranty for the free software. For the sake of both users and authors, it requires that modified versions be marked as changed, "so that their problems will not be attributed erroneously to authors of previous versions." His shared build should therefore say it was changed.